**Domain-specific guided summarization**

Domain-specific guided summarization tailors a guided prompt, meaning one with an explicit framework for the summary, to a single type of document. The Claude Cookbook guide "Summarization with Claude" (August 2024) uses sublease agreements as its example, steering `claude-sonnet-5-5` toward the legal terms and concepts most relevant to that document type. The technique is most relevant for a specific use case where the values to extract are explicitly known. The general guided prompt, by contrast, can be given any type of document.